The name Hosted on Azure, in Claude in Microsoft Foundry, refers to the infrastructure, while Anthropic remains the operator of the service. Anthropic processes prompts and completions on Azure infrastructure and stores retained content there too. Retained content includes material that Anthropic's safety systems flag for Anthropic to review. Operational data is handled differently: it contains no prompts or completions and is stored on Anthropic's systems outside Azure. Safety classifier scores, identifiers, and usage and billing data are examples of it.